**Q: I assumed an agent would treat any folder I list in `resources` as a place to save results. I listed a `sandbox_path` on Amazon Bedrock. Is that enough?**

Listing the folder does not mark it as a destination. On a `sandbox_path` resource, which names a folder or file already in the sandbox of a Claude Managed Agents session, the `is_output` flag controls this, and it defaults to false. Sending null also selects false. Set it to true in the beta create-session request (`POST /anthropic/v1/sessions`), and the model is told to put its finished work there:

```json
{
  "type": "sandbox_path",
  "path": "/mnt/workspace/results",
  "is_output": true
}
```

Because nothing is mounted for a `sandbox_path` and the path is not checked to exist, make sure the sandbox really has that location.